**A retry that drops one parameter**

Repeating a failed Claude API request unchanged doesn't help when the failure comes from a sandbox ID older than 30 days, because the code execution tool never revives an expired container. The retry that works leaves the ID out, so Claude runs in a new sandbox. The parameter to remove is `container`, absent from this Python SDK call:

```python
response = client.messages.create(
    model="claude-opus-5-6",
    max_tokens=4096,
    messages=[{"role": "user", "content": "Generate 100 random numbers and report their mean"}],
    tools=[{"type": "code_execution_20250825", "name": "code_execution"}],
)
```